When a customer reports a billing or account problem, the reply depends on whether the fix is immediate. If it is, the message says the issue is corrected and when the change will appear. If it needs investigation, the message says it is going to the billing team and promises an update by a specific date. Before that choice, the reply recognizes that billing needs prompt attention, states factually what happened and how charges or access were affected, and lists actions with a timeline. This structure is the billing template of `/draft-response`, a skill in Anthropic's customer-support plugin.